After custom tools are written as `@tool` functions with the Agent SDK in Python, they are collected into a server that has a name and a version string. Anthropic's agent-sdk-workshop does this once per tool category, passing the functions themselves in a list. The call that builds the server from `name`, `version` and `tools` is `create_sdk_mcp_server()`.

```python
knowledge_server = create_sdk_mcp_server(
    name="knowledge", version="1.0.0",
    tools=[search_knowledge_base, read_document, send_slack_message],
)
```